An internal chat tool is deployed at 8:00, warms its Claude API prompt cache immediately, and gets its first message at 8:20. That message misses the cache. The default entry needed refreshing at least every 5 minutes, and neither real traffic nor another `max_tokens: 0` warm-up call arrived in the meantime. Entries written in advance expire on the same schedule as any other, because the cache's time to live, or TTL, still applies to them.